Claude Models on Google Cloud (Anthropic managed) organizations authenticate to the Compliance API differently from organizations that hold keys. They create neither Compliance Access Keys nor Admin API keys for it. When such an organization reads the Activity Feed (its list of activity events) or calls the Safety Cases API, the request uses the platform's credentials. It goes to the platform's base URL, with the workspace left out.